**Q: Can Claude on Android show places on a map and get me there, or is it just a text list?**

It can show them on a map. When Claude on Android suggests locations, they can be displayed on an interactive map. Try a request such as "Show me hardware stores within five miles on a map."

Tap any location to see more details about it. Select a location to open it in Google Maps for navigation, with turn-by-turn directions.

One limit affects nearby searches like that example: members of Team or Enterprise plans can't access the location tool, which uses your device's location, at this time.